**SharePoint's own search finds a file, but Claude comes back with nothing and no error. Shouldn't they return the same things?**

They can differ. When the Microsoft 365 connector for Claude searches SharePoint and OneDrive files, it adds `isDocument=true` to every query. Claude therefore finds only files that your tenant's search index marks as documents. If the index doesn't mark a file that way, Claude misses it silently: no error is shown, even though SharePoint's own search finds the file. This explanation applies only to that pattern, where SharePoint search finds the file and Claude doesn't.